A catering quote generator runs a cron job that makes a small Claude API call every ten minutes, only to learn whether the company's encryption key still works. The developer would rather be told when something breaks.

Organization webhooks cover this need. The developer registers a URL, called an endpoint, and Anthropic sends it events about the organization. The feature is in beta on the Claude API, with the beta header `webhooks-2026-10-07`. Events cover customer-managed encryption keys, customer-owned storage, and user profiles, although delivery of the user profile events isn't live. A key that stops working is one of the cases that an endpoint can hear about.

Endpoints are managed through the Admin API under this path:

```
/v1/organizations/webhooks
```

The Claude Console can manage endpoints as well, but only for some event types. The organization needs the feature turned on, or requests return a `404`.